**Exercise: Find the Mistakes in These Setup Notes**

A new hire wrote five lines about calling Claude Models on Google Cloud (Google managed) with Anthropic's tools. Each line contains an error. Try to fix them before reading the corrections.

1. Rust: run `cargo add anthropic`, and you're done.
2. Ruby: run `bundle add anthropic`, then use `Anthropic\Vertex\Client`.
3. PHP: run `composer require anthropic-ai/sdk`.
4. C#: install `@anthropic-ai/vertex-sdk` and create an `AnthropicVertex`.
5. Terminal: use the `ant` CLI for quick tests.

**Corrections**

1. The `vertex::Client` type needs the `vertex` feature of the `anthropic` crate, and `tokio` is added alongside it:

   ```bash
   cargo add anthropic --features vertex
   cargo add tokio --features macros,rt-multi-thread
   ```

2. That class name belongs to PHP. Ruby's client is `Anthropic::VertexClient`, and the setup needs a second gem, added with `bundle add googleauth`.

3. Google's auth library is missing. The full command is `composer require anthropic-ai/sdk google/auth`, after which PHP code uses `Anthropic\Vertex\Client`.

4. The note describes TypeScript, where `npm install @anthropic-ai/vertex-sdk` provides `AnthropicVertex`. In C#, run `dotnet add package Anthropic.Vertex` and work with `AnthropicVertexClient`.

5. The `ant` CLI has no support for this offering. For a test from the terminal, cURL works. For application code, the client SDK covers Python, TypeScript, C#, Go, Java, PHP, Ruby and Rust.

Lines 1 to 3 share a pattern: in Rust, Ruby and PHP the main Anthropic package is installed together with something extra, while TypeScript and C# each pull in a package dedicated to Vertex.